# Troubleshooting a Claude Code Plugin Marketplace: Fields You Can't Find

These entries are for people who operate a Claude Code marketplace, a `marketplace.json` catalog of plugins that users add with `/plugin marketplace add`.

## "I added a `relevance` block, but nobody sees a suggestion"

**Cause:** The `relevance` block on a plugin's entry holds the signals that identify a matching project, and it is only half of the setup. Claude Code shows these suggestions to users solely for marketplaces an admin has listed in `pluginSuggestionMarketplaces`.

**Fix:** Ask the admin to add your marketplace to `pluginSuggestionMarketplaces`.

## "I can't find the catalog option that turns on auto-update"

**Cause:** The option does not exist in `marketplace.json`. An owner has no way to enable auto-update on behalf of users from the catalog.

**Fix:** Tell each user to open `/plugin`, go to **Marketplaces**, and turn auto-update on. In an organization, an admin can instead set `autoUpdate` in managed settings, the configuration applied across the organization's machines.

## "I want to put a git token in the catalog so users can reach a private repository"

**Cause:** No marketplace field stores a git token. Whether a user can reach a git-hosted marketplace or plugin depends on that user's own git setup.

**Fix:** Grant users access to the repository so that git on their machine can reach it. For a plugin delivered from an `archive` source, which Claude Code downloads from a URL, the entry can set `headers` or `headersHelper` instead. A `headersHelper` is a command that must print a JSON object of string values; if it exits non-zero, runs past 10 seconds, or prints anything else, the download doesn't happen.